**`cannot_sign_out_privileged_member`**

`cannot_sign_out_privileged_member` is a `403` error code from the Claude API's Sign Out User endpoint, `POST /v1/organizations/users/{user_id}/sign_out`, in beta for Claude Enterprise organizations. It concerns requests made with an OAuth token. The code means this token cannot sign out a membership admin, or a member whose roles grant owner, user management, or identity and access management.